**`setup did not finish the change to a new CA`: which setup run to use**

`setup did not finish the change to a new CA` in the certificate renewal log of a Claude Enterprise MCP tunnel means setup has to run, and `run init first` is handled the same way. The kind of run depends on where the certificate authority (CA) came from. A CA created by the setup component requires running setup with a new token. A CA that you created requires only running setup again, without a token. Then repeat the renewal, which skips if setup already issued a new certificate.